A generated PowerPoint template skill carries its own template and its own instructions. The .pptx file always travels with it as `assets/template.pptx`, and its SKILL.md embeds every instruction without pointing to anything external, so no reference to the skill that created it is needed. These two requirements, titled "Template in assets/" and "Self-contained SKILL.md", are the first two rules set by Anthropic's ppt-template-creator skill in the anthropics/financial-services repository.